**Q: In the Zoom Apps SDK, my understanding is that Collaborate Mode syncs things between people, and App Communication links copies of the app. Have I got that right?**

You have. Collaborate Mode in the Zoom Apps SDK gives you app state that is shared across meeting participants. App Communication is a separate feature that passes messages between instances of an app, and the example given by the zoom-apps-sdk skill in the Zoom plugin for Claude is messaging between the main client and a meeting. So if several participants should work from the same app state, look at Collaborate Mode. If the instance of your app in the main Zoom client has to send a message to the instance in a meeting, use App Communication.